**How the Claude SDK Tool Runner Works**

An agent that uses custom tools on the Claude Messages API runs in a cycle called the agentic loop. The application sends a request, Claude asks for one or more tools, the application executes them and returns the results, and the cycle continues until Claude has no more tools to call. The tool runner, a beta helper in Anthropic's SDKs, performs that cycle for you. It calls the API, notices tool use requests in the response, executes your tool functions, sends the results to Claude, and repeats until Claude stops requesting tools.

Seven SDKs ship the tool runner in beta: Python, TypeScript, Java, Go, Ruby, PHP and C#. Rust developers write the loop by hand instead. In the same seven SDKs, the tools of an MCP server can be converted into runner tools, so there is no reason to build that bridge yourself.

Anthropic recommends the runner over a hand-written loop, and it is the default for any custom-tool agent on the Messages API. Three needs point to the manual loop instead: human-in-the-loop approval, custom logging and conditional execution.

Automation does not mean opacity. On every iteration the runner yields the assistant message before the requested tools execute, which gives your code a place to intervene. Many control requirements can be met at that point without abandoning the runner. The intervention hooks belong to the SDK helper. They are not separate parameters of the API.